The word "workspace" refers to two unrelated things in the Anthropic Terraform provider. A Claude Platform workspace is managed by `anthropic_workspace`, which has nothing to do with Claude Tag. A Slack workspace's Claude Tag settings need a different resource, one that is given the `slws_` Claude Tag ID in `id`. Connecting the Slack workspace isn't a Terraform task, but claude.ai can do it. For the settings, use `anthropic_beta_claude_tag_slack_workspace`, which relies on the beta Claude Tag API for Claude Enterprise organizations only.